Before treating the host list in a Claude Tag Activity Feed event as complete, check whether it was shortened. Events for a new or edited domain entry (`ccr_agent_proxy_rule_created`, `ccr_agent_proxy_rule_updated`) put the entry's hosts in `hosts`, and when a long list had to be cut they set `hosts_truncated` to `true`. An empty list is also possible: organizations with a customer-managed encryption key, or that couldn't be checked for one, get no hosts there. Access to the beta Claude Tag API requires a Claude Enterprise organization.